**Q: JSON schema enforcement on the Claude API: structured outputs or strict tool use?**

It depends on which JSON you need constrained. Structured outputs apply to Claude's response, which is made to follow a JSON schema that you supply. Strict tool use, a Messages API feature, applies to tool calls: the inputs Claude passes to a tool follow that tool's JSON Schema. An app that parses Claude's answer needs the first, and an app whose functions consume Claude's arguments needs the second.

If you would rather not hand-write the response schema, the SDKs offer typed structured output helpers for the Messages API. They build the JSON schema from a type in your code and then parse Claude's response into that same type.